**Decision Guide: Choosing an Approach for Teaching the AI Fluency Framework**

Claude Academy's course on teaching AI Fluency describes four ways to teach the AI Fluency Framework, whose competencies are Delegation, Description, Discernment and Diligence. Each approach is an entry point suited to particular student contexts and learning objectives. Three things should drive the choice: the students' readiness, the time available, and the learning goals.

**If your students are beginners who need structure,** choose the linear approach. It proceeds step by step from Delegation through Description and Discernment to Diligence, so skills are built in sequence.

**If your students are more experienced and you want freedom in ordering the material,** consider the non-linear approach. You can start with any competency and move flexibly among them, which reflects real-world complexity.

**If your students are more experienced and the goal is depth,** consider the focused approach. It is a deep dive into a single competency.

**If your students are more experienced and you want to present the Framework as processes,** consider the two-loops approach, also called loop-based. It teaches the Framework as nested strategic and tactical processes, and like the non-linear approach it reflects real-world complexity.

Readiness separates the linear approach from the other three. Among the options for experienced students, the learning goal separates depth (focused) from real-world complexity (non-linear or two-loops). Available time is the remaining factor, so check whichever approach you favor against the class time you actually have.